Dmitri, who manages a product design team, sends his first request for a morning summary and expects the result right away. Claude replies by asking which channels matter most to him, and he wonders whether his prompt was faulty.

This is expected behavior in Cowork, the workspace in Claude that connects to tools like Slack and Notion. After the initial prompt, Claude may ask clarifying questions, such as which channels are most important, what timeframe to cover or how to format the briefing. It then builds a plan that appears in the sidebar for review.

Dmitri should answer the questions and read through the plan. The questions and the plan help Claude run more independently and deliver something closer to finished.